The web search tool does not run on every Claude API request that includes it. Supported models such as `claude-opus-5-6` skip the search and reply directly when stable knowledge is enough. That covers established facts, math, science fundamentals and coding concepts. It also covers creative writing and brainstorming, analysis of content the conversation already contains, and ordinary conversational turns such as greetings.